# Decision Guide: Adopting `reg-monitor` or `renewal-watcher`

Two of the Claude Managed Agent templates in Anthropic's anthropics/claude-for-legal repository are `reg-monitor` and `renewal-watcher`. These questions help a legal team decide whether either fits.

**Is the material regulatory feeds?** Choose `reg-monitor`, the counterpart of the regulatory-legal plugin. It watches the Federal Register, agency RSS and TR, using the leaf workers feed-reader, materiality-filter and digest-writer. Its steering event, the instruction that directs a session, is:

```
Check feeds as-of <date>, materiality: <threshold>
```

**Is the material contracts?** Choose `renewal-watcher`, which pairs with the commercial-legal plugin. It looks for renewal and cancel-by deadlines in a contract repository (Ironclad) through repo-reader, deadline-calculator and alert-writer:

```
Scan renewals <X>–<Y> days out, flag playbook deviations
```

**Does the team expect it to run unchanged?** Then neither fits. The repository labels its templates "cookbooks, not products," meaning starting points that will not work until adapted to the team's document management system, contract repository, Slack workspace, notification routing and review cadence.

**Can the team finish the build?** A template supplies a working manifest structure, a reference architecture with security tiers, steering-event examples, and skills that the repository says are proven in the Claude Code plugins. It stops short of a production-ready agent. The remaining tasks are connecting the MCP connectors to the team's systems, choosing the cadence, configuring notification routing, tuning the prompts for the practice, and running an evaluation before the output is trusted.

**Will a lawyer review the results?** One is required. The agents monitor, extract and draft, and the repository says explicitly that they do not replace a lawyer, who reviews, verifies and decides.